**Q: Who audits the companies doing age checks for Claude? I'd like to know there's some outside review before I upload anything.**

Both providers are subject to independent audit. Anthropic uses two third-party companies, Yoti and Persona, to verify that users of its consumer product Claude are 18 or over, and each is independently audited for SOC2 compliance. That holds whichever of the two handles your check. As for what you upload, the provider deletes your selfie, document images and any biometric information once your age has been checked, and Anthropic doesn't store your ID or image.